Workflows, background context, and best practices for a particular domain can be packaged once and reused by agents in Claude Managed Agents, which is in beta. The agent picks up that packaged knowledge by itself when a task calls for it, so a generalist agent gains a specialty. These reusable, filesystem-based packages are called skills.